**Q: What's the rule behind the follow-up email rewrite in the Brand Voice plugin?**

The principle is "Add new value each touch", which means no empty follow-ups. It appears in before-after-examples.md, a reference file in Tribe AI's Brand Voice plugin for Claude Cowork. The generic email offers nothing new: it begins "Just following up on my previous email" and asks for a call. The version with brand voice enforced brings fresh material instead. It announces a newly published Q4 benchmark report on enterprise sales velocity and lists three insights from it that are relevant to the recipient's company. The annotations label this change Data-driven. The report and its figures belong to a fictional B2B SaaS company, so a real follow-up needs the sender's own data.